**`idValue` in Zoom RTMS signature code**

`idValue` is the variable that the Zoom plugin's RTMS troubleshooting guide uses to hold the right identifier for an RTMS signature. It takes `meeting_uuid` when the payload has one, as for meetings, and otherwise `session_id`, which Video SDK payloads carry. The value is then passed to the signature function along with the clientId, streamId and clientSecret:

```javascript
// Extract the correct ID based on product
const idValue = payload.meeting_uuid || payload.session_id;
const signature = generateSignature(clientId, idValue, streamId, clientSecret);
```